**Worked Example: Step 1 of Claude for Manufacturing Onboarding**

Suppose a plant supervisor is setting up the Claude for Manufacturing plugin. The `onboarding` skill is written for people in roles like hers (quality managers, supervisors, estimators, plant managers) and not for IT admins, so Claude is told to use her language and ask one thing at a time. Step 1 has four open questions, none of which offers a product name as a choice:

```
ERP / invoicing    "What do you use for orders and invoicing?"
Design / CAD       "What do you use for design or CAD, if anything?"
Maintenance / CMMS "What do you use for maintenance, if anything?"
Documents / mail   "What do you use for documents and email?"
```

She answers SolidWorks for design, which is not a supported connector. The skill's wording is: *"No supported connector for SolidWorks. I'll run it on exports for now and look at connector options at the end."* Claude notes the name for Step 12 and neither searches, describes setup steps, nor mentions `custom-connector`.

On maintenance she says "I'd have to ask," and that counts as a complete answer.

Next she reports that Autodesk Fusion is already set up. Her word does not settle it, and neither does Fusion's entry in `.mcp.json`: a connector is live only if its tools exist in the session and return. If she asks whether Claude tried connecting it, the scripted reply is *"I didn't attempt a connection; connector auth is always owner-initiated."*

Step 1 checks reachability and shape only, and pulls no business data. Each system's name goes into the profile's `### Systems` section with one state: `live (supported)`, `live (custom)`, `file` or `none`.